Until now, a secondhand bookstore's search has used Claude behind the scenes and displayed only titles in stock. The developer wants results to carry a paragraph written by Claude, plus a "refine this" box where readers can ask for the paragraph to be reworked or expanded.

Both ideas require classifying the offering again on Claude Platform before they ship. One shows Claude's output where only the store's own data used to appear; the other lets people edit or extend a result by prompting. The question is whether the offering is promptable, with open-ended instructions and output, or non-promptable, with the product reliably limiting one or both. The answer determines which end customers (the store's own customers) can be served with Enterprise Frontier Safeguards (EFS) or, on certain models, zero data retention (ZDR).